Message Batch results in the Claude API arrive as a `.jsonl` file, and the unit to read is the line. Every line is its own JSON object and reports the result of a single request that belonged to the batch. A program that calls `GET /v1/messages/batches/{message_batch_id}/results` therefore handles the file line by line instead of treating the body as one result object. The beta type that models one such line, and not the complete response, is `BetaMessageBatchIndividualResponse`.